A DevOps lead at a game studio has two routing aliases on the studio's LLM gateway, neither recognized by Claude Desktop. One points to a model with a 500,000-token window and the other to a model with 300,000 tokens. He plans to enter the larger number.

He should enter the smaller one. `CLAUDE_CODE_MAX_CONTEXT_TOKENS` holds one value per device, and Claude Desktop applies it to every unrecognized model ID for which a session would assume 200K tokens. With `500000`, sessions on the smaller model would assume more than it accepts, and requests past its limit would fail. Setting `300000` in the `env` block of Claude Code managed settings on each device suits both aliases. New managed settings can replace Claude Desktop's policy, including the sandbox, so he adds the variable by following the "Add a key to Claude Code managed settings" procedure.